**Q: Most of our product discussions happen in Slack. Am I right that Anthropic's product-management plugin ships with a Slack connection?**

Yes. Slack is the chat tool among the MCP connections, the links to outside tools, that come with the product-management plugin in Anthropic's knowledge-work-plugins repository. The plugin's README lists it as "Chat (Slack) for team context and stakeholder threads."

Chat is one of seven connection categories in the plugin, and Slack is the only tool that the README names for it. One place chat context appears is the README's `/stakeholder-update` example, where Claude pulls context from the project management tool, chat, and docs before generating an executive summary. For a team on a different chat tool, the plugin's CONNECTORS.md file lists alternatives in each category.